Because one parent-organization key can reach the logs of many children, a read has to say which child it is for. In the Access Transparency transparency log, a beta part of Anthropic's Compliance API in which every child organization has a log of its own, the key makes that choice by passing a parameter named `organization_id`. The selected child must be enrolled. Endpoints and response shapes may change while the feature is in beta, and an organization's log does not exist until its first Access Transparency event is recorded after enablement; before then the endpoints return `404`.